A freelance developer named Tomás has been asked to build a small tool that answers questions about a client's pitch decks. He wonders whether he needs a conversion pipeline before writing anything else. The Claude Cookbook recipe "Working with charts, graphs, and slide decks" (published March 3, 2024) suggests the simpler route first: download the deck as a PDF and pass it directly to Claude through the Claude API as a `document` content block. The recipe, which uses the Anthropic Python SDK and `claude-sonnet-5-5`, calls this a great way to get started and the best-performing approach for some use cases.

Tomás should check two limitations. The recipe states a cap of 100 pages in total across all documents in a request. It also warns that putting multimodal PDFs into embeddings for RAG (retrieval-augmented generation) can cause problems. If either applies, having Claude narrate the deck into text is the alternative.